`srv` and `ccd-cli` are the two folders inside `/usr/libexec/claude-desktop-ssh` on a Linux host with programs preinstalled for Claude Desktop SSH remote sessions. They record versions in different ways. Under `srv`, a folder is named for the SSH helper version and holds the remote server as a file called `server`. Under `ccd-cli`, the Claude Code program file itself takes its version as its name.

```
/usr/libexec/claude-desktop-ssh/srv/<SSH helper version>/server
/usr/libexec/claude-desktop-ssh/ccd-cli/<Claude Code version>
```